`settings-strict.json` is a community-maintained example Claude Code settings file in the `examples/settings` folder of the anthropics/claude-code repository, and the folder's README warns that such examples may be unsupported or incorrect. It disables `--dangerously-skip-permissions`, blocks plugin marketplaces, blocks user- and project-defined permission `allow` / `ask` / `deny` rules, blocks user- and project-defined hooks, denies the web fetch and search tools, and makes the Bash tool require approval. It does not require the Bash tool to run inside a sandbox.